**Failure detail for a failed dream**

When a job that reorganizes a memory store from past sessions ends with the status `failed`, the Claude API's beta Dreams API has a dedicated object for describing the failure. Jobs of this kind are called dreams, and they run asynchronously. The detail about a failed dream is carried by the type named `BetaDreamErrorObject`.